Admin API best practices on Claude Platform fall into a few areas:

* **Naming:** give workspaces and API keys meaningful names and descriptions.
* **Members:** audit roles and permissions regularly.
* **Cleanup:** archive unused workspaces and delete pending invites that are no longer needed.
* **API keys:** monitor their usage, rotate them periodically, and audit each key's `expires_at` field.

The `expires_at` field states when a key expires, and it is `null` for a key without an expiration.